Say Claude is heading the wrong way in Claude Code, you already queued a message with the right instructions, and a half-written thought is still in the input box. You want the turn stopped and the queued instructions delivered, without that unfinished draft going along. Pressing `Esc` does this: the turn is interrupted, the draft is not submitted, and Claude Code holds on to the queued entries and sends them straight away.